**We set `GIT_ASKPASS` to a script that supplies our token, and that should cover Claude Code's HTTPS clones of the private marketplace. It's still failing though.**

It won't cover them: Claude Code doesn't run askpass programs, including one named in `GIT_ASKPASS`. Your git credential helper does stay active during the clone, but it isn't allowed to prompt. In practice, a credential the helper has already saved authenticates the clone, and one it would need to request from you causes a failure. Save the credential ahead of time. For GitHub, these two commands, in this order, store one:

```bash
gh auth login
gh auth setup-git
```